While `permissions.disableBypassPermissionsMode` is set to `"disable"`, the `--dangerously-skip-permissions` flag cannot override it for a single session. That flag normally starts Claude Code in `bypassPermissions` mode, which runs everything without asking. With the key in place, Claude Code ignores the flag and opens the session in a different permission mode, for example the one named in the `permissions.defaultMode` setting.